# How to use PowerShell with Claude Code on Linux, macOS, or WSL

Claude Code's PowerShell tool (in preview) lets Claude run PowerShell commands natively. Windows machines without Git Bash get it automatically, but on Linux, macOS, and WSL you opt in.

**1. Install PowerShell 7 or later.** The `pwsh` executable must be on your `PATH`.

**2. Turn the tool on.** Set `CLAUDE_CODE_USE_POWERSHELL_TOOL=1` in your environment, or add it to the `env` block of `settings.json`.

**3. Optionally route your own commands through PowerShell.** Adding `"defaultShell": "powershell"` sends interactive `!` commands to PowerShell, and it works only when the tool is enabled. A `settings.json` covering steps 2 and 3 looks like this:

```json
{
  "env": {
    "CLAUDE_CODE_USE_POWERSHELL_TOOL": "1"
  },
  "defaultShell": "powershell"
}
```

**4. Optionally switch a skill over.** A skill is a reusable prompt-based workflow. Putting `shell: powershell` in its frontmatter runs its `` !`command` `` blocks in PowerShell, which also requires the tool to be enabled.

**5. Choose the shell for hooks separately.** Set `"shell": "powershell"` on an individual command hook to run that hook in PowerShell. This setting doesn't depend on step 2, because hooks spawn PowerShell directly and work regardless of `CLAUDE_CODE_USE_POWERSHELL_TOOL`.

**6. Check your version if hooks persist variables.** Commands in the PowerShell tool receive variables that hooks persist through `CLAUDE_ENV_FILE`, subject to certain conditions. This needs Claude Code v2.1.296 or later.